**Microsoft 365 connector for Claude**

The Microsoft 365 connector for Claude is an MCP connector from Anthropic, announced on October 16, 2025, that links Claude with Microsoft 365. Once it is connected, Claude can access the user's documents, communications and calendar. Four Microsoft applications are covered: SharePoint, OneDrive, Outlook and Teams. SharePoint and OneDrive supply documents, Outlook supplies email threads, and Teams supplies chats, channel discussions and meeting summaries.